Marta leads a payments team and wants an automated helper to answer review comments on pull requests, but she isn't ready to let it loose on every change. Claude's PR Steward fits: it pushes commits that address review feedback, and attempts to fix failing checks and resolve merge conflicts.

The recommended rollout has two stages. On **Organization settings > Claude Ship**, Marta clicks **Edit** beside the repository and sets **Steward** to **Manual (@claude steward)**, so teammates ask for it by comment or label. When its fixes match what her reviewers would do, she switches the repository to **On**.

Each repository she adds later follows a fixed order: require reviews with GitHub branch rules first, then add the repository, turn on PR Steward for it, and test it by commenting `@claude steward`. She needs an Owner role or the Claude Ship Admin permission.